`ant organization` in the `ant` CLI and its SDK counterpart, `client.organization`, became the out-of-beta home of the Claude Admin API methods on September 30, 2026. Ten areas moved there: organization info, members, invites, workspaces, API keys, rate limits, service accounts, workload identity federation, customer-managed encryption keys, and compliance settings. The releases that introduced these paths also kept `client.beta.organization` and `ant beta:organization`.